**Q: Just starting on an agent loop with Claude. Is there evidence for which optimization saves the most, and a sane default setup?**

Anthropic measured prompt caching as the largest single cost lever on every model and benchmark it tested, cutting agent-loop cost several-fold at high hit rates. Treat that as directional and validate it on your own workload. The reason it matters: each turn resends the system prompt, tool definitions and all prior turns, and caching reprices the already-cached part to the model's cache-read rate, a small fraction of base input.

The robust setup on the Claude API combines two parts. Place one explicit breakpoint (a `cache_control` marker) on the static prefix, and enable top-level automatic caching for the growing tail of the conversation.